**Is there any certificate option for Claude Enterprise MCP tunnels where I can forget about CA expiry?**

None of the three. Whether the tunnel uses a setup token, your own CA, or your own server certificate, you replace the certificate authority (CA) in time, before it expires. The confusion usually comes from mixing up two certificates. The server certificate for the tunnel stack's proxy is renewed by the setup component under the setup token and "your own CA" options, and by you under "your own server certificate." The CA is different: even when the setup component created and added it, replacing it is your responsibility, so track its expiry date.